**Which reader should I tell Claude Fable 5.2 to picture when it writes its final report?**

Describe someone smart who wasn't there. Anthropic's suggested system prompt block for Claude Fable 5.2 final reports and handoffs begins this way:

```text
# Communicating clearly
Write for an intelligent but low-context reader. The person reading has not seen your tool calls, your reasoning or the files you opened, and may be switching in from other work.
```

The block continues with guidance on ordering, wording, and format. Treat it as a starting point and adjust it to your readers and your product. Depending on the use case, you might add instructions about length or ask for specific details, such as a list of changed files. Make the system prompt change in new conversations only, because editing `system` in a resumed conversation can fail the prefix check and return a 400 error.